# Lab: build a small research script with two tools

In this lab you give `claude-opus-5-6` two Messages API tools through the Anthropic Python SDK. Web search locates pages, and web fetch retrieves their full content.

**Step 1. Send one request with both tools.**

```python
client = anthropic.Anthropic()

response = client.messages.create(
    model="claude-opus-5-6",
    max_tokens=4096,
    messages=[
        {
            "role": "user",
            "content": "Find recent articles about quantum computing and analyze the most relevant one in detail",
        }
    ],
    tools=[
        {"type": "web_search_20250305", "name": "web_search", "max_uses": 3},
        {
            "type": "web_fetch_20250910",
            "name": "web_fetch",
            "max_uses": 5,
            "citations": {"enabled": True},
        },
    ],
)
print(response)
```

**Step 2. Note where the settings live.** Adding the `web_fetch` dictionary to `tools` is what enables fetching. It already holds `max_uses` and `citations`; domain lists and `max_content_tokens` would go in the same dictionary.

**Step 3. Follow the work.** For this prompt, `claude-opus-5-6` searches for relevant articles, chooses the most promising results, retrieves their full text with web fetch, and returns a detailed analysis with citations. Your code makes one request to ask for both the search and the analysis.

**Step 4. Change the prompt.** Replace the user content with "read the README from the anthropics/anthropic-sdk-python repository". The message names a document and gives no link. With both tools enabled, `claude-opus-5-6` uses web search to locate the page and then fetches the result. The pairing matters because web fetch accepts only URLs that have already appeared in the conversation, and URLs from earlier web search results qualify by default. A URL found only in Claude's own output does not.